**Q: Adding a new reference dataset to the healthcare fraud-detection skill. What are my options for `kind`?**

Choosing a `kind` is step one in the procedure that REFERENCE-DATA.md gives for the fraud-detection skill in Anthropic's anthropics/healthcare repository. The value describes how the data is fetched and handled, and the procedure lists five choices:

- `csv` saves the file as-is.
- `zip` unzips the download and then ingests it.
- `pdf` converts the document to `policy/*.txt` with pdftotext.
- `cms-catalog` resolves the download from data.json by the dataset's title.
- `mcd-coverage` handles a zip inside a zip.

With the kind chosen, the next step is appending a `SOURCES` entry in `fetch-reference.js`.